**Q: Quantities only on the buy list, or costs too?**

Costs too. The inventory-planner skill in Anthropic's small-business plugin warns against reporting units without dollars, because owners decide about cash and a quantity alone is not a decision they can make. Its gotchas reference gives the contrast: "Order 240 filters" is not a decision an owner can make, while "USD 888" is.

A buy list of quantities with no cost column is the skill's bad example. It tells Claude instead to cost every line, subtotal every vendor, and state the total before asking the owner for approval.